**Account and tooling prerequisites for the Claude apps gateway AWS walkthrough**

The AWS walkthrough for Claude apps gateway, the private endpoint that carries Claude Code sessions to Claude models, lists several prerequisites. Three concern your account and workstation. You need an AWS account with permission to create the example's resources, such as the ECR repository, RDS instance, IAM role, and load balancer. The AWS CLI v2 must be installed and authenticated. Docker must be installed locally as well.